An engineer writing a handler for Claude's incremental output on Vertex AI wants to know what will arrive and when, so that his code can react at each stage. Response streaming sends the reply as a series of typed events within one request. For a reply with one content block (a unit containing text, tool use, or other content), they arrive in this order:

1. MessageStart: a new message is being sent.
2. ContentBlockStart: a new block begins.
3. ContentBlockDelta: a chunk of generated text; this event repeats.
4. ContentBlockStop: the current block has been completed.
5. MessageDelta: the current message is complete.
6. MessageStop: the end of information about the current message.

He can watch the sequence in the Python SDK by adding `stream=True` to `client.messages.create` and printing each event in a loop.